Autodesk Fusion is connected to the Claude for Manufacturing plugin from inside the Fusion desktop app. The user opens *Preferences → General → API* and enables **Fusion MCP Server**. That server runs locally on the user's machine, and it needs Fusion to be open with a document. The plugin's `known-systems.md` reference lists this as the setup step for Fusion, one of its four supported connectors.